**A research assistant stops partway through a web search turn**

Picture a research assistant built on the Claude API with web search, a server tool, enabled. One response comes back paused. The application keeps the conversation going by sending a follow-up request that includes the paused response exactly as it was received, neither trimmed nor rewritten. The way to recognize this case is the response's `stop_reason`, which for such a pause has the value `pause_turn`.